**Saw `federated_actor` in someone's sample, but we only ever get `api_actor`. Are we on an older version of the Safety Cases API?**

No, the difference comes from the platform. In a flagged message read from the Safety Cases API (beta), `actor` is the sender that Anthropic recorded, and its type depends on where the message was sent:

| Platform | `actor` types |
| --- | --- |
| Claude Platform | `user_actor`, `api_actor`, `service_account_actor` |
| Claude Platform on AWS | `federated_actor` |
| Claude Models on Google Cloud (Anthropic managed) | `federated_actor` |

The sample most likely came from AWS or Google Cloud. On any platform, a message has one recorded sender at most, and `actor` is `null` when Anthropic recorded none. Accept unfamiliar types as well, because Anthropic can add them.